Weekly totals from the warehouse export don't match what the product team sees on screen in Google Analytics 4 (GA4), and a data engineer at a news publisher has been asked to sort out the gap.

Google Analytics Skills – Automations.app, a Claude marketplace plugin, includes `ga4-bigquery-reconciliation` for this job. The skill works in two steps. First it plans aggregate queries against the GA4 BigQuery export. Then it reconciles the export metrics with either the GA4 interface or the Data API, so the engineer can compare against the screen his colleagues use or against API results.

The skill's scope is read-only comparison. It is not for changing the export configuration, so any adjustment to how the export is set up falls outside what he should use it for.